**Q: I keep seeing "interest group" mentioned around MCP. What are those for, who runs them, and do they ever wrap up?**

An interest group in the Model Context Protocol (MCP) project is where people identify a problem and talk it through. What comes out of it is problem statements, use cases and recommendations, along with input to working groups and to Specification Enhancement Proposals (SEPs). Facilitators lead it, which is the interest group name for the role that working groups call a Lead. Its lifespan is not tied to a list of deliverables: it carries on for as long as the topic stays relevant. Security is one example of an MCP interest group.